**`<ORGANIZATION_UUID>` and `<COMPARTMENT_UUID>` placeholders**

`<ORGANIZATION_UUID>` and `<COMPARTMENT_UUID>` mark the two spots to fill in when an AWS KMS key policy for Anthropic CMEK (customer-managed encryption key) is limited to specific workspaces. The first takes the Anthropic organization ID. The second takes the compartment ID of every workspace that uses the key.

```json
"Condition": {
  "StringEquals": {
    "kms:EncryptionContext:anthropic:org_uuid": ["<ORGANIZATION_UUID>"]
  },
  "StringEqualsIfExists": {
    "kms:EncryptionContext:anthropic:compartment_uuid": ["<COMPARTMENT_UUID>"]
  }
}
```

This block belongs to the `AllowAnthropicCMEKCrypto` statement. A key already protecting data needs one more statement beyond it.